SSH is one of two ways to connect a server or cluster to Claude Science (beta) in Claude; the other is remote control, which is the recommended one. You make the SSH connection from the Claude desktop app with your existing SSH key. Shell commands run without a sandbox, just as they did in the standalone Claude Science app. On Team and Enterprise, SSH is on by default, but it isn't available to every organization yet. HIPAA organizations follow their own steps for SSH.